"What does 6,000 reasoning tokens translate to on the new model?" asks a developer whose grant-application reviewer runs on Claude Sonnet 4.5. She wants a conversion table before moving to Claude Sonnet 5.6, and her reviewers like reading the model's reasoning next to each score.

No such table exists. Claude Sonnet 5.6 replaces the `budget_tokens` budget with adaptive thinking, where the model determines when and how much to think, and an effort level set in `output_config`. A budget value has no fixed mapping to a level. She should run sample applications at two or three levels, beginning with `medium`, and compare the results.

Thinking blocks from Claude Sonnet 5.6 carry no text by default, so she also needs to request summaries:

```python
client.messages.create(
    model="claude-sonnet-5-6",
    max_tokens=16000,
    thinking={"type": "adaptive", "display": "summarized"},
    output_config={"effort": "medium"},
    messages=[{"role": "user", "content": "..."}],
)
```